Daniel built a permission set that keeps Cowork away from the warehouse staff, attached it to their team, and added everyone. Nothing changed for them, and he suspects a bug.

The likely cause is the members' own role. On a Claude Enterprise plan, custom role capabilities take effect only for members whose role is set to "Custom." Anyone with the User, Admin, or Owner role gets permissions directly from that role, and custom roles assigned to their groups don't supply them.

Daniel can see who still holds the User role with the Role filter in Organization settings > Members. The fix is to migrate those members to "Custom," which for a delegated administrator requires User Management set to Manage. He should do it only after roles and groups are complete and all members are in groups, since members moved too early immediately lose access to all governed features.